**Q: My understanding is that Wix needed a couple of days to get a Claude commerce agent responding. Correct?**

No, it was much faster by Wix's account. Wix reported that its engineers had a working commerce agent taking prompts within fifteen minutes. That figure comes from a pilot, which Wix described in a testimonial in Anthropic's article "Building commerce agents with Claude." Wix said the pilot showed the potential of combining Anthropic's AI capabilities with Wix's commerce platform and its deep expertise in commerce for SMB (small and medium-sized businesses). The company called agents a natural next step in giving merchants powerful commerce capabilities without adding operational complexity.